Claude Platform on AWS, Anthropic's route for AWS customers to use the full Claude Platform, receives new features on the same day that they reach the Claude API. Anthropic says this same-day timing applies to betas as well as to new features. The statement came in the changelog entry announcing general availability.